**One-off schedule**

A one-off schedule runs a Claude Code cloud scheduled task (formerly a routine, in research preview) exactly one time, at a specific timestamp. Typical uses are reminding yourself of something later in the week, opening a cleanup PR after a rollout finishes, and starting follow-up work after an upstream change ships. These runs get no separate allowance: they count against the same hourly limit as other scheduled runs.